**Q: When do my claude.ai plugins actually get downloaded in Cowork and in Claude Code cloud sessions?**

The download is tied to the start of work in both. These are synced plugins, the ones that you or your organization turned on for your claude.ai account, and they load with the id `<name>@synced`. In Cowork, Claude Code downloads them at session start, into the environment that belongs to that session.

Cloud sessions have two triggers: the plugins download when you start a session, and also when Claude starts a thread in your project. A self-hosted environment on Amazon Bedrock or Google Cloud's Agent Platform has differences of its own, so check those separately if that is your setup.